When Claude needs to write a status report organized as "Progress, Plans, Problems," Anthropic's skills collection has instructions for the job. That kind of report is called a 3P update, after the three words that begin with P. The instructions are stored in the GitHub repository anthropics/skills, inside the internal-comms skill, at the path `skills/internal-comms/examples/3p-updates.md`.